# Design notes for a live client on Claude Managed Agents

An interface that follows a Claude Managed Agents session has a receiving side and a sending side.

**Receiving.** The session streams events over SSE and keeps a listable history:

```
/v1/sessions/:id/events/stream?beta=true
/v1/sessions/:id/events
```

Order matters, since the stream delivers only what happens after it opens. Connect first and send events second. After a disconnect, reopen the stream, list the history (narrowed with `types[]=` if useful) to collect seen IDs, and skip those IDs while tailing.

To show text as it is written, add `event_deltas[]=agent.message` to the stream URL. This opt-in produces stream-only `event_start` and `event_delta` events. Treat them as previews: delivery is best-effort, nothing is persisted, and the buffered `agent.message` that follows is the record.

**Sending.** Event names take the form `{domain}.{action}`, and a null `processed_at` tells the interface that an event is queued. A text box maps to `user.message`, a stop button to `user.interrupt`, and allow/deny controls for gated tools to `user.tool_confirmation`. The remaining user events are `user.custom_tool_result`, `user.define_outcome` and, for self-hosted setups only, `user.tool_result`.

A client can also send `system.message` (1–1000 text items) to add guidance to the session's system context, leaving the agent's `system` field unchanged. It needs a model that supports mid-conversation system messages. The launch-your-agent inventory, refreshed 2026-09-21, cites the docs as listing Claude Fable 5.1, Mythos 5.1, Fable 5, Mythos 5, Opus 5.5, Opus 5 and Opus 4.8; other primary models reject the event. During a `requires_action` wait it must trail a tool result in the same request.